After a winery group acquired three estates, its Slack workspaces moved under one Slack Enterprise Grid, which the organization connected to Claude. The developer's inventory of Claude's settings still loops over workspaces and collects the channels in each, and she wonders whether that remains complete.

It doesn't. In the Claude Tag API, a beta for Claude Enterprise organizations only, channels can also be stored under the Grid's ID. A full audit of an organization with a connected Grid lists those channels as an extra step, on top of calling List Slack Channels for each workspace, and reads every page.

Two more Grid cautions apply. Workspaces that aren't set up are missing from the lists and need a check in claude.ai. In a channel shared across Grid workspaces, Claude might use only the Slack defaults (organization-wide values set in claude.ai), whatever the API returns.